After a file disappears from the S3 bucket used by a music-practice app built on Claude, the developer wants to know who removed it, and who else in the AWS account could have.

For an Enterprise Frontier Safeguards (EFS) customer-held bucket on Claude Platform, CloudTrail data events provide the record once they're turned on for the bucket. Each delete that a role makes produces an event naming the role and its source identity, the label Anthropic uses for a session's job. Lifecycle expiry doesn't appear in those events.

The second question has a broad answer. Anyone in that AWS account who can create IAM roles, or who holds wide S3 and KMS rights, is able to read transcripts, review files and file metadata, delete files and cut off Anthropic's access. That reach should be weighed before the account is shared.